Before Claude Desktop on third-party inference can reach BigQuery through Google's remote MCP server, the Google Cloud project that contains the data has to be prepared. That means turning on the BigQuery MCP server in that project and assigning roles to every person who will connect. Each of them gets the BigQuery roles their queries depend on, plus one more role, `roles/mcp.toolUser`, whose display name is **MCP Tool User**.